A developer of library-catalog software has written down one number: what a bug fix costs with Claude Opus 5.5 at `high` effort. He wants rough prices for the other settings without paying for three more trials. Effort is chosen per request on the Claude API and exchanges cost for intelligence.

Anthropic's runs on its subset of SWE-bench Pro, a software-engineering benchmark, supply multipliers against `high` for Opus 5.5. At `low`, cost per task was about a third and the score about 8 points lower. At `medium`, the model's default, cost was about 70% and the score about 2.5 points lower. At `xhigh`, cost was 2.5 times as much for about 1.4 points more. The ratios come from unrounded costs.

He can apply those multipliers to his figure for a first estimate, then test the setting he picks on his own tickets, since the benchmark results are only a guide.